Three weeks are reserved on a real-estate data team's roadmap for splitting their research agent into a planner model and a cheaper helper. A simpler baseline deserves a test first. In two Anthropic search-benchmark measurements, a single Claude Fable 5 matched an orchestrator setup (one model delegating work to another) for less money. On the full, harder BrowseComp set, Claude Fable 5 alone reached the orchestrator configuration's accuracy at 22% to 30% lower cost. On DeepWideSearch, which mixes many-row collection with multi-hop retrieval, Claude Fable 5 at `low` effort matched an orchestrator with a Claude Sonnet 5 worker at 29% lower cost. Delegation did save money on 10 selected routine BrowseComp problems. The team should measure Claude Fable 5 alone, including at `low` effort, and build the split only if it beats that baseline.